**Q: `/teleport` complained about `MERGE_AUTOSTASH` and said nothing was stashed. What's it looking at?**

It is looking at the git stash state of your local checkout. Claude Code's teleport feature, the `/teleport` command, can report three stash problems:

- `Nothing was stashed: this checkout has a MERGE_AUTOSTASH record`
- `Nothing was stashed: refs/stash is set, but git lists no stash entries`
- `the stash list holds something /teleport did not put there`

Yours is the first: the checkout has a `MERGE_AUTOSTASH` record, so Claude Code stashed nothing. All three are teleport requirements errors, and each message names the git condition to inspect. `Branch '<branch>' was not checked out` belongs to the same group, with the branch name in place of `<branch>`.